Which step of preparing a museum audio tour takes longest: research, scripting or fact-checking? The PHP developer has been asking the agent to print "step begins" and "step ends" lines, then parsing them.

Claude Managed Agents (beta) emits phase markers on the session's stream when the agent has dynamic workflows turned on. `workflow_run.phase_started` fires when a workflow run enters one of its phases, and it includes `workflow_run_id` and `workflow_run_phase_id`. `workflow_run.phase_ended` fires when the run leaves a phase, and it includes those two fields plus `phase_started_id`.

In PHP the fields are `workflowRunID`, `workflowRunPhaseID` and `phaseStartedID`. Java spells the last one `phaseStartedId`, and C# and Go use `PhaseStartedID`. The developer can start a clock on the first event and stop it on the second for the same run and phase, with no text parsing.